At two in the morning an incident responder sees errors from a service she has never touched. She needs to know which team owns it and whom to contact.

Datadog keeps that information in Service Catalog definitions, which hold a service's owner, team, links and contacts. The `datadog-api` skill in Anthropic's claude-tag-plugins repository lists one path for them, `/api/v2/services/definitions`, which supports both GET for reading and POST for writing. It takes a `schema_version` parameter.

```bash
curl "${DD_API}/api/v2/services/definitions" \
  -H "DD-API-KEY: ${DD_API_KEY}" \
  -H "DD-APPLICATION-KEY: ${DD_APP_KEY}"
```

`${DD_API}` is the API host, such as `https://api.datadoghq.com`. If the contact details need updating, definitions are written with `POST /api/v2/services/definitions`, adding the `Content-Type: application/json` header because that request has a body.